A sourced report from Claude is something that users of third-party (3P) Claude Desktop deployments could request starting with v20.24353.0 on 2027-01-05, provided that they have a remote connector or web search available. Administrators should expect the cost in tokens: dozens of model requests may go into one report, all charged against the organization's token limit. Users find the feature in the Claude tab, in the + menu, under the name Research.